A property-management firm runs its tenant maintenance chat on Microsoft Foundry (hosted on Azure). Today the app simply drops messages older than a week, which loses the history of recurring leaks. The developer would prefer a summary of old reports followed by the latest messages in full, and had Claude Opus 4.7 in mind.

Keep-tail compaction (beta, `compact-2026-09-04`) replaces the workaround, though not on that model. The Azure-hosted listing is the shortest of any platform, at seven models: Claude Opus 5.5, Opus 5, Opus 4.8, Sonnet 5.6, Sonnet 5.5, Sonnet 5 and Haiku 5.5. Claude Opus 5.6, Opus 4.7, Opus 4.6 and Sonnet 4.6 are absent, along with every Fable and Mythos model. The developer can pick one of the seven, or look at Microsoft Foundry (hosted on Anthropic), which lists Claude Opus 4.7.